**Q: Which hostnames belong on the server certificate I'm issuing for our MCP tunnel in Claude Enterprise, and do I need to declare what it's used for?**

Hostnames go in the Subject Alternative Name, and you have two ways to fill it in. You can list a DNS name for each route's hostname, or you can use one wildcard that covers all routes:

```
*.<your-tunnel-domain>
```

With the list, every route on the Claude Enterprise MCP tunnel needs its own entry.

The purpose is declared in the `ExtendedKeyUsage` extension, and the rule for it is conditional. If the extension is present, it must include `serverAuth`. A certificate without the extension doesn't break this rule. Both requirements apply only when you issue the server certificate yourself.